Revocations made after a backup do not survive its restore in self-hosted Claude Managed Agents, so an environment key that you had cut off can authenticate a worker again. Shut each such key out a second time while the old server is running and the sandboxes are still stopped. You need the environment ID and the key's ID (such as `etok_01AbCdEfGhIjKlMnOpQrStUv`), and the tool is `cma-server-admin revoke-key`:

```bash
echo "$ANTHROPIC_API_KEY" | ./cma-server-admin revoke-key \
  -base-url http://127.0.0.1:8400 -env env_01595EKxaaTTGwwY3kyXdtbs \
  -key-id etok_01AbCdEfGhIjKlMnOpQrStUv -key-file -
```